**The CLAUDE.md hierarchy**

CLAUDE.md files in Claude Code form a hierarchy of memory files, organized by who each one is for. The project-level CLAUDE.md sits in the project's root directory and is shared with the team. The user-level CLAUDE.md sits in your configuration folder, belongs to you alone and applies across all your projects. Both are Markdown files that give Claude Code persistent memory.